Out of habit, Viktor wipes his Claude Code conversation whenever he changes how Claude should respond. Today he's an hour into debugging a data pipeline, wants shorter answers, and doesn't want to start over.

His habit dates from older versions. An output style is the set of instructions that determines Claude's role, tone, and response format in a session. Before Claude Code v2.1.251, a newly selected style applied only after running `/clear` or starting a new session. From v2.1.251 on, a mid-session switch takes effect with the next message.

So Viktor can run `/config` in the terminal, select **Output style**, choose Concise, and keep typing. His next message is handled under the new style. If a machine still runs a version before v2.1.251, `/clear` or a new session remains necessary there.